`user`, `seat_tier`, `rbac_group` and `organization` are the values of the `source` field in the Spend Limits API for Claude Enterprise. The field sits on a member's effective spend limit row and identifies the level that the limit resolved from, with `user` meaning a per-user override. These four are not a closed list. Scope types are an open set, so a client should let an unrecognized value fall through instead of failing on it.